A code reviewer on a hotel concierge-bot project flags that the token renewal function calls two different time functions and suggests picking one. In Anthropic's Python refresh sample for Linked billing (Claude Platform OAuth, beta), each has a separate job:

```python
issued_at = int(time.time())
started = time.monotonic()
# after a successful POST, with body = response.json():
expires_at = issued_at + body["expires_in"]
refresh_expires_at = issued_at + body["refresh_token_expires_in"]
```

`issued_at` is captured before the request goes out. Adding the response's `expires_in` gives the access token's expiry, and adding `refresh_token_expires_in` gives the refresh token's. Both are Unix seconds, saved with the hotel's tokens in the secret store. `started` is never stored. It serves one comparison: when the first request is lost, `time.monotonic() - started` is checked against `SECOND_REQUEST_DEADLINE_SECONDS`, which is 4, to decide whether a second request may still go out.